**Dimension fields in Get Per-User Token Usage rows**

`model`, `product`, `context_window`, `inference_geo`, `speed` and `rbac_group_id` are dimension fields on rows from the Claude API's legacy Get Per-User Token Usage endpoint (`/v1/organizations/analytics/user_usage_report`; Claude Enterprise plan, `read:analytics` scope). Each is null unless it is included in the `group_by[]` parameter.

```json
"context_window": "0-200k",
"inference_geo": "global",
"model": "claude-opus-5-5",
"product": "chat",
"rbac_group_id": "rbac_group_012rppKaSVsmTo6NqRDXQXNF",
"speed": "fast"
```

Grouped rows can still hold nulls, such as `model` and `context_window` for code execution. A user in several RBAC groups (teams) counts fully in each group's rows, so group sums can exceed the organization total.